**Does `block_binding` work with `between_tools` on Claude Sonnet 5.5?**

*I run Claude Sonnet 5.5 with `thinking: {"type": "between_tools"}` to turn off up-front thinking. Can I add `thinking.block_binding` to get past a "bound to a different conversation" error?*

Not with that thinking type. On Claude Sonnet 5.5, and on Claude Haiku 5.5 as well, the Claude API's `block_binding` field works only with `thinking: {"type": "adaptive"}`. To use `prefix_mismatch_behavior: "drop_block"` on either model, send adaptive thinking along with the `thinking-binding-controls-2026-08-01` beta header. The other fix doesn't use `block_binding` at all: remove the block named in the error plus every `thinking` and `redacted_thinking` block after it, retry, and keep those blocks out of later requests.